Leaf version `0x02` of the Access Transparency transparency log (beta) is rebuilt only by `axt-verify` `v0.2.0` and later; every release rebuilds `0x01`. A leaf version is the entry format for an event. Check your release with:

```bash
axt-verify version
```

After the log starts writing a version your release does not rebuild, each event with such a leaf is reported as a verification failure, with exit status `1`. That includes events that have none of the version's optional fields. Leaves of versions the release does rebuild verify as before.